Priya, a marketing analyst, added a Claude plugin that her colleague runs in Claude Code, and in an ordinary claude.ai chat part of it never seemed to fire. A plugin bundles skills, MCP connectors, commands and agents into one unit, and its components don't all work in every app. Support differs across chat, Cowork, the Claude desktop app and Claude Code.

Agents and hooks are the likely cause here. They can run commands on a computer when Claude Code runs there, and in Cowork sessions on that computer. Chat skips them, except in a conversation with the unified Claude experience, which combines chat and Cowork.

Before relying on the plugin, Priya should look up each of its components in the Claude docs page "Plugin feature support across platforms." The plugin is saved to her account, so she can switch to Cowork or Claude Code without installing it again.